A criminal defense clinic student has been using a template tool for notes to his client all semester. Now he needs to write to the lawyer on the other side, and next week he owes the court an update. He assumes the same tool will do.

It won't. The client-letter skill in the legal-clinic plugin of Anthropic's claude-for-legal repository does not write anything to opposing counsel or a court. The skill's explanation is brief: "Different audience, different skill." Its templates address clients, in plain language with an enforced reading level target, and cover appointment confirmations, document requests and brief status updates.

For opposing counsel or a court, the skill points to `/draft` or `/status court`. The student uses those for his two tasks and keeps client-letter for routine notes to the client.